When someone keeps trying to get around the restrictions in a product built on Claude, the response is to throttle or block that person. Alongside that, the team keeps watch for any reply from Claude that goes beyond what the product's limit allows. Together these two activities make up monitoring the limit, a guardrail that helps an offering stay classified as non-promptable.